**Our network team wants a checklist before they provision a host for the Inference hooks endpoint. What do I send them?**

Anthropic has to be able to reach your AI security server, the service it calls for Inference hooks verdicts in Claude Enterprise organizations. Send them these requirements:

- The URL uses `https://` on port 443.
- The host is publicly routable.
- The host has an IPv4 address.
- The certificate validates against the public CA trust store.

Mention one more detail if the host will be dual-stack: Anthropic connects over IPv4 even when IPv6 addresses exist too, so the IPv4 address is the one that needs to accept traffic.